**Keeping the Claude Code view from following new output**

Scrolling up in Claude Code's fullscreen rendering, a research-preview mode of the CLI, pauses auto-follow so that incoming output doesn't move the view. Ordinarily, reaching the bottom again restarts it. If you would prefer the pause to survive both scrolling to the bottom and sending another message, there is a setting for that: open `/config`, find Auto-scroll, and set it to off.